**Briefing: What ClassDojo's AI Features Offer Families**

**Context.** ClassDojo, a small North American education company, builds its AI features on Claude through the Claude Platform. Families are part of its user base: Anthropic's case study counts 45 million kids, families and teachers in 180 countries. Tom Pryor, ClassDojo's Head of Product, said, "For parents, Claude helps them stay connected to and monitor their child's education."

**Dojo Tutor.** In this ClassDojo tutoring product, Claude has two jobs. It helps tutors get ready by analyzing previous sessions and creating custom lesson plans, and it generates highlight reels from tutoring sessions so that families can see their children's progress. One parent said of the video highlights, "I love seeing their interactions because when I'm present, my child often hesitates before responding to the tutor. This feature gives me insight into their sessions without having to be there."

**Homework Helper.** According to Pryor, this tool "breaks concepts down in a way that empowers parents to support learning without doing the work for their child."

**Language access.** Anthropic's case study notes that one in five US families don't speak English at home and calls breaking down language barriers a critical need. ClassDojo sees Claude helping here through real-time translation and resources in families' native languages. The case study presents this within ClassDojo's vision for the future of education.